**Making a mod's command or tool ready on turn one in Claude Code**

A mod author usually wants a new slash command in the user's hands, and a new tool in Claude's, from the opening turn of a session. That requires registration to happen in a hook that finishes ahead of the first prompt. Claude Code holds the first prompt until the `session.start` hook has run, which makes it the hook for both kinds of registration. The two additions differ in audience: the user types a command such as `/standup`, while Claude decides to call a tool such as a ticket lookup.